A podcast production company wants a show-notes agent. Its existing scripts use `claude-sonnet-4-6`, and the developer needs to know whether she can keep that model when she builds the agent visually, and which others she could try.

She can keep it. The Claude Console agent builder for Claude Managed Agents supports these models, and it is in beta on every one:

- **Fable:** `claude-fable-5-2`, `claude-fable-5-1`, `claude-fable-5`
- **Mythos:** `claude-mythos-5-2`, `claude-mythos-5-1`, `claude-mythos-5`, `claude-mythos-preview`
- **Opus:** `claude-opus-5-6`, `claude-opus-5-5`, `claude-opus-5`, `claude-opus-4-8`, `claude-opus-4-7`, `claude-opus-4-6`, `claude-opus-4-5-20251101`
- **Sonnet:** `claude-sonnet-5-6`, `claude-sonnet-5-5`, `claude-sonnet-5`, `claude-sonnet-4-6`
- **Haiku:** `claude-haiku-5-5`, `claude-haiku-4-5-20251001`

She picks `claude-sonnet-4-6` in the builder's model field and writes the system prompt. To compare it with `claude-sonnet-5-6`, she can change the model and start a test session in Console's inline session runner.